Claude Platform on AWS lists memory stores for all models, in beta, through the Managed Agents API. These stores give Claude Managed Agents a way to keep things like user preferences and prior mistakes from one session to the next. The environment type limits their use on this platform: a session on a self-hosted environment can't attach a memory store. Store calls there use the beta header `agent-memory-2026-07-22`, and pairing it with `managed-agents-2026-04-01` returns a 400 error.